# Sizing a Reorder in the Inventory-Planner Skill

Anthropic's small-business plugin, published in the GitHub repository anthropics/knowledge-work-plugins, includes an inventory-planner skill that works out how much stock a business should reorder. The calculation starts from sales velocity, meaning units sold per day. The skill measures velocity over a 7-day window and a 28-day window, but the order quantity is always built on the 28-day rate, called `sizing_velocity`. A hotter 7-day rate is never used for this purpose.

Two lines define the calculation:

```
target    = (60 + lead_time_days) × sizing_velocity
order_qty = target − stock_on_hand − units_on_order
```

The first line sets how much stock the business should have. It covers 60 days of selling plus the vendor's lead time. The skill's reasoning is that stock has to last from the day it lands until the next order lands. A target of a flat 60 days would come up short by the length of the lead time, and it would do so on every cycle.

The second line removes what the business already holds or has coming. Units already on order are always subtracted. Sometimes the inbound quantity is not known, and in that case Claude is told to state that the number assumes nothing is inbound, so the owner knows what the figure rests on.

Subtraction can take the result below zero. The skill instructs Claude never to return a negative quantity. A result under zero means there is already enough stock, and the item is placed on the no-action list.